**Posted by someone writing a UI component**

*I want a fixed list of label values for our Claude sign-in button so teammates pick from a dropdown. What belongs in it?*

Six phrases are listed for the sign-in button in Claude Platform OAuth (beta), and you can use any of them. Four end in "with Claude":

- Continue with Claude
- Log in with Claude
- Sign in with Claude
- Sign up with Claude

Two begin with "Link your Claude":

- Link your Claude identity
- Link your Claude account

Those six make up your dropdown. Leave out "Link your Claude organization", which is the phrase for the separate Linked billing button. Claude Platform OAuth is prerelease software, so its behavior can change during the beta.